**I build agent systems and I'm curious about the architecture Daniel MacArthur's team is developing for rare disease diagnosis. How is the work divided?**

Professor Daniel MacArthur of the Centre for Population Genomics described a multi-agent approach: a team of AI agents, each specialised to search for one type of information relevant to a patient's diagnosis. One might check population databases, another searches clinical registries, and another monitors published literature. He said his team was building it with Anthropic and with researchers and engineers at the Murdoch Children's Research Institute and the Victorian Clinical Genetics Service. The end state was still a goal when he spoke: agent teams that work together 24 hours a day, keep checking the latest information, and update human curators whenever something could be relevant to a particular child's case.